Some constructs in a source language, such as error unions or inheritance, may have no counterpart in the target. In a migration run with the Claude Code Migration Kit, each of these gets one canonical translation and no more. Two duties follow: implementers must not devise an alternative mapping for a listed construct, which counts as a rule violation, and reviewers flag any unlisted construct so it can be added. The mappings live in the table in Section 2 of `templates/RULEBOOK.md`.